**Q: We fixed three of the four things that rewrite history in our Claude Fable 5.2 agent. I like strictness, so can I flip production to `"error"` now and handle the last one next sprint?**

No. Under preserved thinking in the Claude API, setting `prefix_mismatch_behavior` to `"error"` fails any request whose replayed thinking blocks don't match the conversation before them. Your fourth cause is measured but unfixed, so it would turn into 400 errors for live users, and a stale block fails again on each later request that replays it. Production should never run `"error"` while such a cause remains. Set `"drop_block"` explicitly as the stopgap: it loses the reasoning after the edit point and keeps serving.